A grader is anything that grades an answer in an eval, whether it's code, a model, or a person. Code suits fields where an exact check works, such as a project ID like `MER-2524`. An LLM judge, a second model that decides whether an answer is right, suits fields where two different sentences can both be correct. People suit answers that come down to judgment, as well as specialized, high-stakes work. Claude Academy's rule is to pick the quickest method that's also reliable and scales.